**Running and debugging with the Tines 3B connector**

The Tines 3B connector for Claude has a capability that its marketplace listing calls "Run and debug." It lets Claude trigger workflows in the user's Tines 3B tenant and inspect their runs, executions, outputs, and logs. The connector's list of tools includes these three:

```
execute
get_execution
get_execution_logs
```